**The EFS pages I'm reading keep saying a workspace keeps EFS traffic apart. We call Claude through Google Cloud. What plays that role for us?**

Your Google Cloud project does. Most of the Enterprise Frontier Safeguards (EFS) pages are written for Claude Platform, where a workspace is the boundary between EFS traffic and everything else. On Claude Models on Google Cloud (Google managed), where EFS is in beta (Preview), the project is the boundary. That is why the setup calls for a project used only for end customers with EFS. On the models that EFS covers, that project refuses requests without an active user profile, so your own traffic and end customers without EFS belong in other projects.